An edited message on claude.ai's web app or in Claude Desktop takes its attachments along again, so a user whose file caused a block has to remove that file during the edit. Editing, whether of the rejected message or an earlier one, is the right move there and in the mobile apps, and a new chat works too. Posting a fixed version as an additional message is the move to avoid. These steps apply when Inference hooks deny a request in a Claude Enterprise organization.